Awaiting the member list directly in Rust yields just one page of an Anthropic organization's members from the Claude Admin API. Code that needs the later pages as well calls `.auto_pager()` on the list call in place of `.await`. Neither form is usable until the Rust SDK (releases from August 26, 2026 on) is added with its Admin API feature enabled, which `cargo add anthropic --features admin` does.

```rust
// one page only
client.beta().organization().users().list(UserListParams::new().limit(10)).await
```